To learn which transactions went into a particular Pine Labs payout, how much was settled and what status the settlement has, a merchant can ask Claude, giving either a date range or a UTR (an identifier used to look up the settlement). This settlement tracking is available once the merchant account is connected through Pine Labs Payments Assistant, a plugin in the Claude marketplace.